**Keeping track of concessions when a customer counters**

A plant that issues a fresh quote each time a customer pushes back on price can end up with several versions circulating and nothing showing what it gave away. To prevent that, a counter-offer is handled by editing the quote that already exists and keeping a record of each change with its reason. This instruction to Claude is Step 9, titled "Handle the negotiation loop," of `quote-build`, the make-to-order quoting skill in Anthropic's Claude for Manufacturing plugin.